A developer building a study-helper agent notices that whatever a student says on Monday is gone when a new conversation opens on Tuesday. In Claude Managed Agents, sessions are isolated by design, so nothing carries over without a memory store, a persistent filesystem-like store that the agent can read from and write to across sessions.

Anthropic's "Agents that remember" workshop (Code with Claude 2026, Workshop W3, in the anthropics/cwc-workshops repository) attaches one at session creation. Passing a `--resource` flag of type `memory_store` to `ant beta:sessions create` mounts the store into that session's container:

```bash
ant beta:sessions create --agent "$AGENT" --environment-id "$ENV" \
  --title "Recall test (with memory)" \
  --resource '{"type":"memory_store","memory_store_id":"'"$MEM"'"}'
```

`$MEM` holds the ID of a store created earlier with `ant beta:memory-stores create`. The `ant` CLI in this workshop is a preview build, and the workshop is sample code that is not maintained.